Which languages does a legacy system use, how is it built, and what deployment and config descriptors does it have? The code-modernization plugin in the anthropics/claude-plugins-official repository has Claude work this out from the file extensions and manifests under `legacy/$system`, where `$system` is the system's name. The result is reported to the user along with a rough split of the files. This stack-detection step is Check 1 of the plugin's `modernize-preflight` command.